A solar installer's quoting tool answers a single customer message by looking up roof dimensions, local tariffs and panel stock. That takes six API requests, and the developer wants to know whether a token allowance would apply to each request or to the whole job.

Task budgets on the Claude API apply to the whole job. The feature is in beta, uses the header `task-budgets-2026-03-13`, and supports models such as `claude-sonnet-5-6`. The budgeted unit is one agentic turn, also called an agentic loop: everything Claude does in response to one user message that carries no tool results. A turn can span several requests.

In the quoting tool, the customer's message opens the turn, and the follow-up requests that return tool results continue it. The `total` in `output_config.task_budget` should therefore be sized for all six requests together.